Once a Slack channel has stored its choice of how Claude takes part, that choice can be switched to another but cannot be removed. Before anything is stored, Claude goes by the mode picked in Slack when there is one, and by `automatic` when there is not. The Anthropic Terraform provider's documentation for `anthropic_beta_claude_tag_slack_workspace` says this nothing-stored-yet state appears on a channel as a null `reply_mode`.